Browsing lets Claude open sites, read pages, click, and fill in forms while it works on a task. Claude can do this in either of two browsers: the one built into Claude Desktop, or the user's own Chrome browser through Claude in Chrome. The built-in browser is reachable only while Claude Desktop is open, the same condition that applies to local files and to computer use, where Claude operates apps on the user's screen.